A platform architect has been asked how long it will take to add a new AI model to the company's stack, and she wants a real example of a fast integration. According to Anthropic's customer story, the neobank bunq added Claude in just days. The main reason was bunq's in-house LLM router, a layer bunq built to manage different models, providers and configurations. Its internal benchmarks helped as well. In the team's words: "Our internal benchmarks and LLM router made it easy to test and integrate quickly." bunq's team also credited help from Anthropic, saying, "The Anthropic team was always on hand to support us, from optimizing prompts to scaling up capacity." The architect can note that bunq's speed rested on having the router and benchmarks already in place.